Anthropic's citations feature, which makes the Claude API return the document passages behind Claude's claims, offers three advantages over asking for sources in a prompt. On cost, `cited_text` (the extracted supporting passage) does not count toward output tokens, so you might save money if your prompt had Claude output direct quotes. On reliability, citations are guaranteed to contain valid pointers to the provided documents. On quality, Anthropic's evaluations found the feature significantly more likely than purely prompt-based approaches to cite the most relevant quotes.